Whenever a server ends one of its subscriptions, Olu's MCP (Model Context Protocol) client retries the same request in a loop. Sometimes the retry can never succeed, and he needs a way to tell the cases apart.

SEP-3415, the MCP Events extension proposal created 2026-10-05, requests five general-purpose error codes. They also travel inside `terminated` signals, which tell a client that its subscription has ended, and the client branches on them:

- `NotFound` and `Unsupported` mean rediscover and resubscribe. A server lists its event types with `events/list`.
- `Forbidden` means stop.

Olu replaces his blind retry with that branch. He should also know that the SEP left one matter open: whether these should be new code allocations or `InvalidParams` with typed `data`. The current MCP specification, not the SEP, holds the authoritative requirements.